**Open workflow runs: two ways to get past them**

Open workflow runs, running or paused, stop a Claude Managed Agents session (beta) from accepting changes to its agent's `tools` or `mcp_servers`. There are two routes to clearing them. The active route is a `user.message` event asking the agent to stop its runs. The passive route is to hold the update until each run has ended. A `user.interrupt` event is not a third route: it leaves runs open, and the update is rejected again once the interrupt is done.